A grant-writing service tells its agent what a finished proposal must achieve and has the work evaluated against that. Sometimes sending the goal fails with a 400 error. At other times it is accepted, yet nothing happens for a while.

The feature is defined outcomes in Claude Managed Agents (beta, header `managed-agents-2026-04-01`), set with the `user.define_outcome` event. In a session with async tools, timing determines what happens:

- While the session is `running`, a `user.define_outcome` event waits until the turn ends.
- At `requires_action`, the event gets a 400 error.
- An outcome evaluation also waits until the turn ends.

The service should check the session's state before sending. If the session is at `requires_action`, hold the event and send it once the session has left that state.